**Getting `AGENTS.md` content into Claude Code without removing `CLAUDE.md`**

Suppose a repository keeps its instructions in `AGENTS.md`, but a `CLAUDE.md` that you don't want to delete is taking precedence in Claude Code. Or suppose the session is one that is unable to load `AGENTS.md` on its own. One remedy covers both situations: put a `CLAUDE.md` beside the `AGENTS.md` and have it import that file. Imported files load together with the `CLAUDE.md` that imports them.